When only the strongest performers can produce a good product brief, business review or specialized recruiting screen, the cause is often an unwritten process they carry in their heads. Capturing that process in a skill passes it to the whole team. For this reason, Anthropic's guide to deploying Claude Cowork ranks this kind of work as the pilot category with the largest payback, and calls it "expertise-dependent but process-driven."